The business-pulse skill in Anthropic's small-business plugin honors an owner's stored preference for docx, md, notion or canva output by delivering the same pulse content in that form. It produces a DOCX or markdown file, a Notion page created through the connector at a named destination and never overwriting, or a Canva Doc created through the Canva connector. The Canva Doc is a new design each run, named with the date, and its tables become lists. When Notion or Canva is not connected, Claude falls back to the visual HTML artifact and explains that reason.